Carlos manages build workstations for an automotive supplier and wants to know whether old assistant transcripts are really being removed on schedule. Two counters in Claude Code's `retention_sweep` OpenTelemetry event answer that. Both are strings, so he casts them to numbers first.

An `error_count` above zero means the sweep ran into errors while listing or deleting files. Data older than the retention period, which `cleanupPeriodDays` sets, can therefore still be on the machine.

A `files_past_cutoff` above zero has two possible meanings. Either the sweep failed to delete files past the retention period, or it found stale synced skills and plugins folders. Because of that ambiguity, Carlos should read `files_past_cutoff` together with `error_count` for the same machine.